**We want the Code tab in Claude Desktop for our Claude for Government users. That's the "Claude Code" switch, right?**

No, the **Code** tab has its own control. In Claude for Government, Claude Code running inside Claude Desktop's **Code** tab is turned on by the **Code in Claude Desktop** switch. The **Claude Code** switch does not enable it; that is the switch needed for the Claude Code command-line tool, which is in early access. Sign-in differs as well: Code tab sessions sign in through Claude Desktop.

One piece is shared. If a device has the Claude Code managed settings deployed for the command-line tool, the `env` block of those settings (the environment variables that administrators fix for Claude Code) still applies to Code tab sessions on that device.